**Design note: what a Linked billing back end stores, and when**

Claude Platform Linked billing (beta, Claude API) links a customer's Claude organization to your app in three steps, and each step leaves something to persist.

*Profile ID.* A user profile is your organization's record for a customer. Plan one for each Claude organization that will link, and reuse an existing profile instead of creating another. With the Anthropic Python SDK, creation takes a name and your customer ID:

```python
client = anthropic.Anthropic()
profile = client.user_profiles.create(
    name="Example Customer Inc.",
    external_user_details={"reference_id": "cust_2abc3def"},
)
```

Store `profile.id`, a value like `uprof_01HV9Z`.

*Approval secrets.* A click on the link button triggers creation of a `state` value and a PKCE code verifier, the random secret that proves your back end started the approval. Both stay server-side, associated with the browser session and the customer's record. The back end then posts JSON to `https://auth.claude.com/v1/oauth/par`, receives a `request_uri`, and redirects the browser to the approval page. This pushed authorization request keeps the approval's details out of the browser. It needs a plain HTTP client such as `httpx2`, bundled with the Python SDK, since no SDK covers that host.

*Connection and tokens.* After checking the callback's `state` and `iss`, the back end trades the code for a connection ID and OAuth tokens and saves them. The `billing:attribution` scope is the baseline; a refresh token requires `billing:attribution offline_access` with **Offline access** turned on, and its necessity depends on how you bill. Make the stored connection replaceable: adding `offline_access` for an already linked customer creates a new connection that supersedes the old one.